**What labels do sandboxes carry on self-hosted Claude Managed Agents? I'm building lookup helpers, and one of them returns an empty result.**

It depends on what you're looking up:

- Docker Compose containers: filter with `label=cma-server.session=<session ID>`.
- GKE: `sandboxes` in the `cma` namespace, selected by `anthropic.com/session-id=<session ID>`.
- Other Kubernetes: `sandboxclaims` in the `cma` namespace, with that same selector.
- Sandbox pods: `anthropic.com/role=sandbox`.

For example, this lists sandbox pods with their nodes:

```bash
kubectl -n cma get pods -l anthropic.com/role=sandbox -o wide
```

When a session lookup comes back empty, check the session ID, and check that you're on the right Docker host or in the right namespace. On Kubernetes, an ended session's sandbox is also deleted minutes after the session ends, which leaves the lookup with nothing to find.